**What is MCP?**

*Q: Everyone on my team keeps saying "just hook it up over MCP" when I ask how Claude Code could read our Jira tickets. I nod along, but honestly I have no idea what that stands for. Is it some proprietary Anthropic format?*

A: MCP stands for Model Context Protocol, and it is an open standard for connecting AI tools to external data sources and services. The connection goes through MCP servers, which give Claude new tools. Servers cover Slack, Jira, databases, browsers, and hundreds of other integrations. When your teammates say to hook Jira up over MCP, they mean adding an MCP server for Jira to Claude Code, so that Claude gains tools for working with it.